Quotes at a solar-panel installer are rendered to PDF in memory. The Java backend then writes each one to a temporary folder, uploads it from there for Claude, and removes the temporary copy afterwards.

The detour through the disk is unnecessary. The Claude Files API upload in the Claude Java SDK accepts three kinds of input on `FileUploadParams.builder()`: a path such as `.file(Paths.get("/path/to/doc.pdf"))`, a byte array with `.file(byte[])`, or a stream with `.file(InputStream)`. The rendered quote is already a byte array, so it goes in directly:

```java
// quoteBytes is the byte[] holding the rendered PDF
FileMetadata meta = client.files().upload(
    FileUploadParams.builder()
        .file(quoteBytes)
        .build());
```

If the renderer produced an `InputStream` instead, that would be passed to `.file(...)` in the same position. The call returns a `FileMetadata`, and it uses `client.files()` with no beta header, which needs SDK 2.56.0 or later.